**`leaf_index` mismatches and refused proofs in `axt-verify`**

`leaf_index` identifies the position that an inclusion proof is for in the Access Transparency transparency log (beta). `axt-verify`, Anthropic's verifier, fails the check when a returned proof carries a `leaf_index` other than the one it asked for. It does the same when the proof for an event that the Activity Feed served you is refused with `400`, `401`, or `403`. Both cases count as verification failures and end in exit status `1`.